**Q: Is viaNexus only meant for stock research, or does it claim a wider scope?**

Its claimed scope is wider than stocks. In the viaNexus vAST listing on the Claude marketplace, viaNexus describes itself as "the leading financial data marketplace and fintech infrastructure for AI workflows." The word "leading" is the company's own description. It says it offers one unified integration that covers four areas: agentic finance, global macro, corporate actions and equity research. Equity research is therefore one of four stated uses, alongside macroeconomic work, corporate events such as dividends and splits, and finance tasks carried out by AI agents.